Lena, a frontend developer, tells Claude Code to rename a button label and then wants to swap the quoted text in her prompt. She currently arrows to the closing quote and backspaces carefully. Text objects in Claude Code's vim editor mode (turned on via `/config` → Editor mode) name such a piece of text directly. In NORMAL mode they follow an operator such as `d` (delete), `c` (change) or `y` (yank, meaning copy), so `ci"` changes the text inside double quotes.

Each object has an inner form with `i` and an around form with `a`:

- `iw`/`aw`: word
- `iW`/`aW`: WORD, delimited by whitespace
- `i"`/`a"`: double quotes
- `i'`/`a'`: single quotes
- `i(`/`a(`: parentheses
- `i[`/`a[`: brackets
- `i{`/`a{`: braces

Combining them, `daw` deletes around a word and `yi(` copies inner parentheses.